**Hunting an hours-old error across a Kubernetes deployment**

A recipe-planning app's on-call engineer hears that an agent failed this morning, but the last few log lines on the cluster show nothing unusual.

With self-hosted Claude Managed Agents on Kubernetes, start by storing the name of the server's Deployment in `$server`:

```bash
server=$(kubectl -n cma-server get deployment -l anthropic.com/role=server -o jsonpath='{.items[*].metadata.name}')
echo "$server"
```

Empty output means you should check that `kubectl` points to the right cluster. Stay in the same terminal and print the migration log (the database schema change that runs before servers start), then the end of each server's log:

```bash
kubectl -n cma-server logs job/$server-migrate
kubectl -n cma-server logs -l anthropic.com/role=server --prefix --tail=20
```

That second command shows only the end of each log. Because the engineer needs something older, they replace `--tail=20` with `--tail=-1`, which lets them search the whole server log.